Yuki's team used to ship their design-review plugin from `main`, but now finished work lands on a separate `release` branch. Unfinished merges to `main` keep getting treated as new versions.

In Anthropic's directory, the tracked branch or tag is where the directory checks for new versions of a plugin. To follow a different one, Yuki opens the plugin in the developer portal at claude.ai/directory/manage, edits the **Tracked branch or tag** field on the **Settings** tab, and selects **Save**. The directory then scans the newest commit there as a new version.

The version that is already live stays up. A publish request that is still waiting gets canceled by the change. The branch or tag can't be changed while the plugin is with a reviewer, so in that case Yuki has to wait.